**I read all of Field monitor's `agent.md` and found nothing about running weekly. What am I missing?**

A second file. The Field monitor quickstart for Claude Managed Agents keeps its schedule in a deployment, `deployment-weekly-field-digest.yaml`, which opens like this:

```yaml
name: Weekly field digest
agent: "./agent.md"
environment_id: "./environment.yaml"
vault_ids: []
```

The deployment is named `Weekly field digest`. It points to the agent with the relative path `"./agent.md"` and to the environment with `"./environment.yaml"`. Despite its name, `environment_id` holds a file path in this template. The `vault_ids` list is empty. Further down, the same file defines `initial_events`, `schedule` and `budget`, and the weekly timing you were looking for is under `schedule`.